`BetaCloudConfigParams` is the value given to `Config` when a Claude Managed Agents (beta) environment is created with the Anthropic C# SDK, and its `Networking` property holds the network settings. Assigning a `BetaLimitedNetworkParams` there gives the environment limited networking. The options `AllowedHosts`, `AllowPackageManagers` and `AllowMcpServers` should stay unset unless the job requires them.

```csharp
using Anthropic.Models.Beta.Environments;

var environment = await client.Beta.Environments.Create(new()
{
    Name = "my-dev-env",
    Config = new BetaCloudConfigParams { Networking = new BetaLimitedNetworkParams() },
});
```